**I assume Claude Tag gets a better feel for our organization the longer we use it. Does Anthropic actually claim that?**

Anthropic does make that claim. Its product page for Claude Tag, the product that brings @Claude into Slack threads and channels, states: "The longer Claude works with your team, the more it understands how your organization thinks, how decisions get made, and who owns what." The claim covers three things: the organization's way of thinking, its decision process and the ownership of work. Anthropic also describes Claude Tag as having memory across threads and days within a channel, drawing on previous conversations there.